Claude Managed Agents, Anthropic's suite of composable APIs for building and deploying production-grade agents, has capabilities beyond its credential handling, persistent sessions, and hosting options. Anthropic lists four additional ones: outcomes, multiagent orchestration, permission policies, and webhooks. Outcomes are the capability that lets an agent grade its own work against a rubric.